Claude Platform keeps its explanation of model naming under the title "Model IDs and versioning". The page describes how model IDs work, how aliases work and how pinned snapshots work, so all three concepts are covered in one place: https://platform.claude.com/docs/en/about-claude/models/model-ids-and-versions. A model ID is the string that identifies a model, and it can differ by platform. Claude Sonnet 5.5, for instance, is `claude-sonnet-5-5` on the Claude API and `anthropic.claude-sonnet-5-5` on Amazon Bedrock.